After a one-line configuration change, a customer support triage agent stops handing tickets to its billing and shipping specialists, and it no longer asks a second model for guidance. The developer had sent only this:

```json
{"multiagent": {"type": "multiagent_20261001"}}
```

The agent was previously of the `coordinator` type. In Claude Managed Agents (beta), the update that moves an agent from `coordinator` to `multiagent_20261001` replaces the whole `multiagent` block, and anything omitted falls to its default. Without `subagents.predefined_agents`, the list of agents available for delegation is empty, so both specialists are gone. Without `advisor`, the model consulted for guidance is disabled.

Stored values survive omission only in later updates, once the agent already has the new type. The move should have carried the agent list and the advisor. To repair the agent now, the developer sends both in another update and creates a new session.